**I copied my default `anthropic` provider block, `workspace_id` and all, to make an admin version. Anything to change?**

Remove `workspace_id`, because the organization-level block can't set it. In a Terraform configuration for the Claude API that covers both organization and Managed Agents resources, this second block needs an `alias` and a `profile` argument naming the organization-level profile, the one created by `ant auth login --profile admin --scope org:admin`.

```hcl
provider "anthropic" {
  alias           = "admin"
  organization_id = var.organization_id
  profile         = "admin"
}

resource "anthropic_workspace" "research" {
  provider = anthropic.admin
  name     = "research"
}
```

Every organization resource or data source has to point at the block through its own `provider` line, as the workspace does here. Anything that omits the line uses the default, unaliased block of Anthropic's Terraform provider.